**Printing readable replies from a TypeScript Agent SDK loop**

To print the words of a reply from a stream of TypeScript Agent SDK messages, collect the text blocks of a message's content into one string:

```typescript
const q = query({ prompt: "Hello!", options: { model: "claude-opus-4-7" } });
for await (const msg of q) {
  if (msg.type === "assistant") {
    console.log(msg.message.content.filter((block) => block.type === "text").map((block) => block.text).join(""));
  }
}
```

The check that selects the right messages is `msg.type === "assistant"`. Loops over the V2 `session.stream()`, available only up to 0.2.x, used an identical filter.